**No error, but nothing reaches Claude: silent drops in Claude Code channels**

A server can send events without seeing any failure while Claude receives none of them. With Claude Code channels (research preview), this happens when the MCP server wasn't loaded as a channel in that session, or when it is blocked by the organization's policy. Claude Code then throws away the server's `notifications/claude/channel` events and reports nothing back. An error-free send therefore doesn't prove delivery. On Team and Enterprise plans, channels work only after the organization has explicitly enabled them.